**I'd like to list a bunch of example requests so Claude knows when to pick my skill in Claude Code. Where do they go, and can I write as many as I want?**

Put them in `when_to_use`, a frontmatter field in `SKILL.md` for extra context about when Claude should invoke the skill, such as trigger phrases or sample requests. Claude Code appends that text to `description` in the skill listing.

There is a cap. To reduce context usage, the listing truncates `description` and `when_to_use` together at 1,536 characters. The limit covers the two fields combined, so lead with the key use case.

```yaml
---
name: api-conventions
description: API design patterns for this codebase
when_to_use: Requests such as "add an endpoint" or "fix this error response"
---
```